Configuring a Google Cloud workload identity provider for Claude Tag takes two values from Claude's admin settings: the Issuer and the Subject prefix. Google fetches keys from the issuer, so the JWKS URL can be skipped. Your organization ID (**Tenant ID for tokens**) and the prefix-form **Attribute condition** appear alongside them. All are rows on the **Set the workload identity provider to accept these values** card, reached by clicking **Connect a Google Cloud identity** under **Cloud roles**. On this first visit, leave with **Cancel** and come back to connect once the Google Cloud setup is done.